**Port forward to my Claude Desktop SSH host says "administratively prohibited". My box also needs its own SSH port and key. What now?**

Those are two separate fixes. You are forwarding in your own terminal because Claude Desktop leaves port forwarding off on its connection, typically with a command like this:

```bash
ssh -N -L 3000:localhost:3000 devbox
```

If reaching the machine needs a specific SSH port, add it to that command with `-p`. If it needs a specific key, add it with `-i`.

The message `open failed: administratively prohibited` has to be fixed on the remote machine. Ask its administrator to enable `AllowTcpForwarding` in `sshd_config`.